**Q: Claude Code says "Instruction file not loaded" and gives a path, but the file is sitting right there on disk. Is it missing or what? Do I have to fix this?**

The file exists; a read restriction kept Claude Code from loading it. The notice appears in the conversation view of an interactive session and concerns a memory file, one that holds instructions for Claude:

```text
Instruction file not loaded (a Read deny rule covers it):
path: .claude/rules/shared.md
```

The parenthetical gives the reason, and the `path:` line names the file. If the restriction is intended, do nothing: the session runs without that file's instructions. Otherwise, address the stated reason and start a new session. Before v2.1.292, the file was named at the end of the same line, after the reason.